The customer's file, under Claude for Manufacturing's shared reply rules, holds only what the sendable block of the reply holds. Hours, rates, margin and the cost build-up are internal figures: they go in the internal cost sheet, a file of its own, and never in the customer's file. Each file is named for what it is plus its reference, as in `quote-Q-EXAMPLE-MEDICAL-4402A-01.docx`, and every file is named in the reply.